`setTranslationLanguage()` is the transcription client method in the Zoom Video SDK for Web that translates live transcriptions into another language. The Zoom plugin's live transcription guide, from Anthropic's knowledge-work-plugins repository, treats translation as optional, so an app calls this method only if it needs translation. Called with no argument, it disables translation.

```javascript
import { LiveTranscriptionLanguage } from '@zoom/videosdk';

const transcriptionClient = client.getLiveTranscriptionClient();

await transcriptionClient.setTranslationLanguage(
  LiveTranscriptionLanguage.Spanish
);

// Disable translation
await transcriptionClient.setTranslationLanguage(); // No argument
```